**Kilo by Anaconda: An Overview**

Kilo by Anaconda is an AI coding agent. Developers and engineering teams use it for four kinds of work on code: planning, writing, debugging and reviewing. It appears on the Claude marketplace at claude.com, where it is labeled an "Agentic Engineering Platform" powered by Claude.

The marketplace listing names the jobs for which teams pair Kilo with Claude models: changes that take multiple steps, refactors (restructuring of existing code) and reviews of pull requests. The listing adds that all of this work stays grounded in three things belonging to the team, namely its own codebase, its environments and the models it has approved.

Four working surfaces are supported. A developer can use Kilo in VS Code, in JetBrains, in the CLI (command-line interface) or in Kilo Desktop. The listing presents these as one agent across a workflow, saying that sessions and context follow the user from tool to tool. The practical result it claims is that "You describe a task once instead of re-explaining it in every tool."

Beyond editing code, the listing describes a single app in which a user can write code with an agent, run notebooks and manage conda environments. It states that this comes with access to 19,000 vetted packages, and it groups these abilities under the heading "Code, analyze, and build with AI."